Searching the request options for a way to watch the summary appear while Claude Opus 5.6 or Claude Sonnet 5.6 is mid-thought turns up nothing, because the Claude API has no such setting. An interface built on either model should be designed for the sequence that actually occurs: no text while a block's reasoning runs, and the summary once it ends. That late summary is carried by `thinking_delta` events, in a stream requested with `display: "summarized"`.